To fill in the Salesforce connect form in Claude Tag, an admin needs a client ID, a client secret and a hostname. Salesforce uses different names for these. The client ID is what the connected app calls its Consumer Key, shown on the app's **Settings** tab, and the client secret is its Consumer Secret. The hostname, something like `yourcompany.my.salesforce.com`, is the org's My Domain host.